To learn when a User joined an RBAC Group, and what that User's email is, a Claude Enterprise organization can read the response of the Claude API's Add RBAC Group Member endpoint. The moment of the addition comes back as an RFC 3339 date-time string such as `"2024-10-30T23:58:27.427722Z"`, and the address as a string such as `"user@example.com"`. In the returned `RBACGroupMember` object, the first is `created_at` and the second is `email`. Only Claude Enterprise organizations have the RBAC Groups API.